# Questions and answers: updating an older scvi-tools script

These answers draw on `environment_setup.md`, which belongs to the scvi-tools skill in Anthropic's Bio-Research plugin.

**How can I tell which API my environment has?** Test for the setup method on the model class. If it is absent, the deprecated 0.x API is in use and scvi-tools should be upgraded.

```python
import scvi

if hasattr(scvi.model.SCVI, 'setup_anndata'):
    print("Using scvi-tools 1.x API")
else:
    print("WARNING: Using deprecated 0.x API - please upgrade")
```

**Why does my setup line need rewriting?** Release 1.x introduced breaking changes. The call that prepares the dataset `adata` moved from `scvi.data` to the model class, while the line that creates the model stayed the same.

```python
# OLD (0.x) - DEPRECATED
scvi.data.setup_anndata(adata, layer="counts", batch_key="batch")
model = scvi.model.SCVI(adata)

# NEW (1.x) - CURRENT
scvi.model.SCVI.setup_anndata(adata, layer="counts", batch_key="batch")
model = scvi.model.SCVI(adata)
```

**What replaces the other 0.x functions?** `scvi.data.view_anndata_setup(adata)` is now `scvi.model.SCVI.view_anndata_setup(adata)`. The job of `scvi.data.register_tensor_from_anndata(...)` is built into `setup_anndata`.

**Do models other than scVI share that method?** Each model has its own in 1.x. scANVI calls `scvi.model.SCANVI.setup_anndata` with the scVI arguments plus `labels_key="cell_type"`. totalVI calls `scvi.model.TOTALVI.setup_anndata(adata, layer="counts", protein_expression_obsm_key="protein")`, and PeakVI calls `scvi.model.PEAKVI.setup_anndata(adata, batch_key="batch")`.

**My script runs several models on one GPU. What belongs between them?** The reference calls `torch.cuda.empty_cache()` to clear the GPU cache between models. For monitoring, `torch.cuda.memory_allocated()` returns the allocated memory and `torch.cuda.memory_reserved()` returns the amount that the reference labels as cached.